**Q: My understanding is that the MCP Financial Services Interest Group sponsors the finance-related SEPs. Can I ask it to sponsor mine?**

That understanding is mistaken. The Financial Services Interest Group (FSIG) does not independently sponsor SEPs, and independent ownership of standards-track changes to the Model Context Protocol (MCP) is outside its scope. It also does not stand in for a Working Group, which holds the delegated role of making technical decisions and delivering the work. What FSIG does offer is SEP input, given in collaboration with the relevant Working Groups: problem statements, use cases, implementation experience and draft proposals. Its exploratory solutions and extensions may inform what a Working Group does too. Bring your idea to FSIG for that kind of input, and work with the relevant Working Group on the proposal.